**Q: I keep seeing the name "Claude Cowork." I'm brand new to all of this, so what is it actually for?**

Claude Cowork is a way to collaborate with Claude on shared workspaces and long-running tasks. That is how the Claude Help Center describes it, and those two needs are the ones to match against your own work: a workspace you share, or a task that runs for a long time. Cowork comes with features that support this kind of collaboration. You can organize tasks with projects, schedule recurring tasks, use live artifacts, use a built-in browser, and let Claude use your computer. It is available on web, desktop, and mobile.